When a Claude Messages API request includes web fetch and certain domains should be off limits, those domains are written as strings in a block list on the tool entry. The opposite need, naming the domains that fetching is allowed from, has its own list. On `web_fetch_20250910` the block list is `blocked_domains` and the allow list is `allowed_domains`; neither is required.

```json
"tools": [
  {"type": "web_fetch_20250910", "name": "web_fetch", "blocked_domains": ["example.net", "example.org"]}
]
```